**Bubbles that differ from message to message**

For bubbles that don't all look alike in the Claude Desktop app's Code tab, a Claude Code mod (v2.1.329 or later) supplies as many as four looks. The looks follow no fixed sequence, and a message doesn't change its look once it has one. To set this up, give `UserMessage` or `AssistantMessage` in the `style` object a list of objects, as in this JavaScript:

```javascript
await $.theme.set({
  style: { AssistantMessage: [{ rotate: -1 }, { rotate: 1 }] },
})
```